# Design note: a data-labeling job on the Message Batches API

**Context.** An app has hundreds of records for Claude to label, one request per record, and nobody reads the labels as they are produced. Labeling data is one of the jobs that suit a Message Batch, a group of requests sent to the API together, as are summarizing large document sets and testing a prompt on hundreds of examples. The same app has a customer chat window, which stays on standard requests because a person is waiting for each reply.

**Platform.** The job needs a platform that has the Message Batches API: the Claude API, Claude Platform on AWS, or Claude Models on Google Cloud (Anthropic managed). Amazon Bedrock, Microsoft Foundry and Claude Models on Google Cloud (Google managed) don't have it. A move to Amazon Bedrock or to the Google managed offering would change the design, since Amazon Bedrock and Google Cloud each have a batch method of their own.

**Structure.** The job follows the three steps of using a batch:

1. Send every request in a single call.
2. Retrieve the results when Claude has finished.
3. Sort the successes from the failures, and resend the failed requests in a new batch.

**Timing.** Two limits shape the schedule. Although most batches finish within an hour, the upper bound is 24 hours, so anything that depends on the labels has to cope with a full day's wait. A retry is a new batch, with its own wait. The second limit concerns retrieval: results remain available for 29 days after the batch is created. That period runs from creation and not from completion, and step 2 must happen before it ends.